A carpenter who builds custom shelving needs to add a new customer, put a new item in his catalog, and prepare a price offer. He also has an outdated offer and a duplicate customer record to clear away.

Qonto MCP, the connection offered by the Qonto plugin in the Claude marketplace, brings his Qonto business account into Claude and includes tools named for these jobs. For clients, there are `create_client`, `get_client`, and `delete_client`. For products, there is `create_product`. Quotes are served by `create_quote` and `delete_quote`.

Once connected, Claude can manage clients, products, and quotes in the account. The new customer corresponds to `create_client`, the catalog item to `create_product`, and the offer to `create_quote`, while `delete_quote` and `delete_client` match the cleanup.